**Q: So Claude sent back an encrypted thinking block that's gibberish to me. I figure it's useless and I should strip it from the conversation history. Correct?**

It's unreadable to you, but it isn't useless. With extended thinking, Claude returns a redacted thinking block (`redacted_thinking`) when internal safety systems flag its reasoning. The block contains the actual thinking text in encrypted form, in its `data` field. You can't read that content, but you can still include the block in future conversation turns, and doing so means Claude doesn't lose context from its previous reasoning. For a multi-turn application using Claude on Vertex AI, keep the redacted block in the assistant message when you send the conversation history back.